**Choosing how to identify upload files for Claude's browser use tool**

Start with one question: can the component that drives the browser read your application's files directly? If so, Claude can point the opt-in `file_upload` member of `browser_toolset_20260801` at filesystem locations using `paths`. If not, your application stages the files for the browser and assigns identifiers whose meaning is entirely its own to define. Those identifiers travel in `document_ids`. Whichever input you support, it should resolve only to files that were staged for the task at hand.